tl;dv, the meeting intelligence company, looked forward to using Claude's expanding capabilities, according to the Claude case study about it. Longer context windows, meaning more material that the model can consider at one time, were of particular interest. tl;dv wanted them for more comprehensive multi-meeting analysis, with the aim of going from 30 meetings analyzed at once to hundreds. The case study presents this as a future direction and not as a shipped feature.